**How wide is the worker's IAM role on Google Cloud?**

*We use Claude Models on Google Cloud (Anthropic managed) with self-hosted Managed Agents. One project holds a staging workspace and a customer-facing one. Is the staging worker confined to staging?*

Its reach is the whole project. On Claude Models on Google Cloud (Anthropic managed), where Claude Managed Agents is in beta, a self-hosted worker authenticates with the platform's credentials instead of the environment service key. The worker's IAM role applies to every workspace in the Google Cloud project. Dividing one project into several workspaces does not limit what the worker can reach, so your staging worker's role also applies to the customer-facing workspace.

If either workload is untrusted, give it a separate project. Each untrusted workload should have its own.